**Q: My own channel server won't register in Claude Code. Is there some approval list? How do people test these things?**

There is. While Claude Code channels (MCP servers that push events into a session) are in research preview, only channels on the approved allowlist can register, and custom ones aren't on it. For building and testing, start Claude Code with `--dangerously-load-development-channels`, for example:

```bash
claude --dangerously-load-development-channels server:webhook
```

After you confirm a prompt, the flag bypasses the allowlist for the entries you name. It skips nothing else: the `channelsEnabled` organization policy is still enforced, so the flag can't get around an organization that hasn't turned channels on. Use it for code you are developing, and never to run channels that come from untrusted sources.